Finance will approve higher spending on a meeting-minutes tool that calls the Claude API, but only after seeing what the extra money gets. A single "fastest setup" doesn't answer that.

A measured latency search ends with two results side by side. An eligible configuration clears the quality bar, holds any limit on the second wait (a wait other than the chosen one), and sits within the cost limit per task. The fastest eligible configuration on the chosen wait is taken twice: once among those costing no more per task than the baseline, which is the current setup, and once among all eligible ones. The first shows what the changes give with no money added. The gap between the two is what the extra dollars buy. Each result lists its tied set and says whether it meets a target, if one was given. The report recommends one, and the user decides.